Wanting to step back from operations, the creator of a walking-tour audio app tries to lower his own role in the company's Claude Console organization. Nobody else is an admin. He sends the role change through the Admin API:

```
POST https://api.anthropic.com/v1/organizations/users/{user_id}
```

The response is a 400, and `error.details.error_code` reads `cannot_remove_last_rbac_role`. The Admin API returns this when a request would leave the organization without an admin.

The order of steps solves it. He makes someone else an admin first, then repeats his own change. Both steps manage admins, so they need a credential allowed to do that, such as the access token he gets as an admin by signing in with the `ant` CLI. If IP allowlisting is on, he uses that token from an address on the list.